**Capturing the server's election key before announcing**

To compete for "newest copy" in a Claude conversation, an MCP App widget must first obtain the `{createdAt, seq}` pair that its server returned in `structuredContent`. It accepts the key only if `createdAt` passes `Number.isFinite`, then fills `orderKey` and `seq`, sets `keyFinalized` to `true` and broadcasts through its own `announce()` function. All of this happens in a `toolresult` event listener, attached before the `App` from the `@modelcontextprotocol/ext-apps` TypeScript SDK connects:

```ts
type CartResult = { items?: string[]; createdAt?: number; seq?: number };
const app = new App({ name: "cart-demo", version: "1.0.0" });

app.addEventListener("toolresult", (params) => {
  const sc = params.structuredContent as CartResult | undefined;
  if (sc && Number.isFinite(sc.createdAt)) {
    orderKey = sc.createdAt;
    seq = Number.isFinite(sc.seq) ? sc.seq : undefined;
    keyFinalized = true;
    announce();
  }
});
await app.connect();
```